Picking a model for an agent whose tools run on your own sandbox worker means choosing among five families. Haiku offers `claude-haiku-5-5` and `claude-haiku-4-5-20251001`. Sonnet offers `claude-sonnet-5-6`, `claude-sonnet-5-5`, `claude-sonnet-5` and `claude-sonnet-4-6`. From Opus come `claude-opus-5-6`, `claude-opus-5-5`, `claude-opus-5`, `claude-opus-4-8`, `claude-opus-4-7`, `claude-opus-4-6` and `claude-opus-4-5-20251101`. Mythos contributes `claude-mythos-5-2`, `claude-mythos-5-1`, `claude-mythos-5` and `claude-mythos-preview`, and Fable adds `claude-fable-5-2`, `claude-fable-5-1` and `claude-fable-5`. These are the supported models for custom tools in self-hosted sandboxes, a beta feature of Claude Managed Agents.